After acquiring a competitor's meal-kit support bot, a developer replays old conversations through her own organization on the Claude API with Claude Opus 5.5. The requests succeed and her error alerts stay quiet, yet some answers ignore reasoning that is plainly in the stored history.

One possible cause involves the thinking blocks, the pieces of Claude's earlier reasoning that her code sends back. When a block was produced by another account and that account is no longer in good standing, the API can drop it. The drop doesn't fail the request, and Claude Opus 5.5 answers without that block's reasoning.

To see what happened, she can read the response's `input_transformations`, which lists the thinking blocks the API dropped or let through. On the Claude API, "account" means the organization. The rule also covers Claude Fable and Claude Mythos models, Claude Opus 5.6 and 5, Claude Sonnet 5.6 and 5.5, and Claude Haiku 5.5.